# Office hours notes: one question per language on Claude API version `2026-10-21`

Four developers brought problems from upgrading their Claude API SDKs to the releases that use version `2026-10-21`.

**Ruby: "Our startup banner printed `Anthropic::BedrockClient::DEFAULT_VERSION`. Did it move to the Vertex client?"**

No. The constant is removed from `Anthropic::BedrockClient` and from `Anthropic::VertexClient` alike, so the banner has to stop using it.

**PHP: "On v1, my code says a tool doesn't allow direct callers, but I set that myself."**

The developer showed this:

```php
$tool = CodeExecutionTool20250825::with(allowedCallers: [AllowedCaller::DIRECT]);
in_array(AllowedCaller::DIRECT, $tool->allowedCallers, true);
```

Version 1 stores the value of the enum case, so looking for the case itself gives false, with no exception to signal it. The fix is to look for the value:

```php
in_array(AllowedCaller::DIRECT->value, $tool->allowedCallers, true);
```

**Java: "`build()` throws `IllegalStateException` in my interceptor tests."**

The tests construct their own `HttpRequest` with only a method. A base URL is now mandatory for a request you build yourself:

```java
HttpRequest request = HttpRequest.builder()
    .method(HttpMethod.GET)
    .baseUrl("https://api.anthropic.com")
    .build();
```

**C#: "I heard 13.0.0 is the Apache 2.0 version. Should I look for `Anthropic.Mcp` 13.0.0?"**

That number belongs to the `Anthropic` package only. `Anthropic.Mcp` goes from MIT to Apache 2.0 at its own version 1.0.0, and so do `Anthropic.Bedrock`, `Anthropic.Vertex`, `Anthropic.Foundry`, `Anthropic.Aws`, and `Anthropic.GoogleCloud`. Version 1.0.0 of each of these needs `Anthropic` 13.0.0, so upgrade them together.